The review and maintenance cadence in the `/kb-article` skill, from the customer-support plugin in Anthropic's knowledge-work-plugins repository, starts from the premise that knowledge bases decay without maintenance. Two of its activities are new article review and known issue updates. New article review happens before publishing and consists of peer review, plus a subject matter expert (SME) when the content is technical. Known issue updates happen weekly, and they refresh the status on all open known issues.